Grant-finder software for community theaters sends Claude across the web to look for arts funding. To keep irrelevant material out of the prompt, the developer has started sketching a trimming step that would cut search results down before Claude reads them.

Claude Platform's web search and web fetch tools offer dynamic filtering for this. Claude filters the results inside the code execution environment, a sandbox for running code, before they enter the context window. The developer doesn't need to list the code execution tool in the request to get it. When dynamic filtering runs, the API automatically provisions whatever code execution the filtering needs for that request. With `web_search_20260209`, `web_fetch_20260209` or later in the request, that code execution also carries no charge beyond standard token costs.